Multi Round-Trip Requests, the Model Context Protocol (MCP) proposal numbered SEP-2322 and created on 2026-02-03, specifies a simple way to handle a server-initiated request that arises inside a client-initiated request. Its typical case is an elicitation request, in which the server asks the client for more information, sent during a tool call. The design needs neither a storage layer shared across server instances nor statefulness in load balancing. SEP-2322 is a Final, historical record, so the current MCP specification governs actual requirements.